# How to let a CMEK organization run Claude Science code on members' machines

Claude Science can run code on a member's own computer or on a server reached over SSH, and not only in Anthropic's cloud. On Team and Enterprise plans, an organization that uses customer-managed encryption keys (CMEK) can use both options once an Owner enables them. The exception is a key that covers only some workspaces, which rules these options out.

**Check the prerequisite.** If your organization keeps **Chat and Cowork unified** off, or has zero data retention for Claude Code, set up Claude Science in Cowork before anything else.

**Change the settings.**

1. Open **Organization settings > Claude Science** and turn on **Members' computers**. In a CMEK organization it is off by default.
2. If members need SSH, leave **SSH** on.
3. Also for SSH, open **Organization settings > Claude Code** and turn on **Desktop**. This switch is not limited to Claude Science, so it affects members elsewhere too.

**Tell members where to work.** Claude runs code on these machines only when the member sends the message from the Claude desktop app on their computer. A message sent from the web or from a phone does not run code there.

**Plan around two missing features.** Remote control, the other method for connecting a server or cluster, is not usable by Claude Science in a CMEK organization, so SSH is the route to those machines. Auto-review is also unavailable.